`PreCompact` and `PostCompact` are the Claude Code hook events on either side of context compaction. `PreCompact` fires before compaction, and `PostCompact` fires after compaction completes. A hook attached to either one is a user-defined shell command, HTTP endpoint, MCP tool call, LLM prompt or subagent that Claude Code executes automatically when the event fires.